**Repeated `jti` values from Claude Tag**

`jti` is the token ID, and in Claude Tag's federated agent access a gateway normally sees the same one on many requests. Claude Tag reuses a token for a session's requests to the same gateway for about five minutes. Reuse ends sooner if the gateway answers 401 to that token. A plain 403 from the gateway does not cause a refresh.